Fable and Mythos models are both supported by the Managed Agents builder in the Claude Console, which is in beta on every model. The three Fable IDs are `claude-fable-5-2`, `claude-fable-5-1` and `claude-fable-5`. The four Mythos IDs are `claude-mythos-5-2`, `claude-mythos-5-1`, `claude-mythos-5` and `claude-mythos-preview`. Opus, Sonnet and Haiku models are supported for Claude Managed Agents as well.